**Our team gets a long pile of security findings and nobody knows where to start. Does Checkmarx have anything that sorts them, and what does it sort by?**

It does. Triage Assist is the Claude-powered prioritization agent in the Checkmarx application security platform. As Checkmarx's Claude Marketplace listing describes it, Triage Assist takes every finding and ranks it by real-world risk in your own environment. The result is that your team works through a prioritized list of attackable vulnerabilities. Prioritization is one of the capabilities the listing names, alongside detection, remediation, and a unified view.